**`container.id` in a follow-up Skills request**

The `id` key of the `container` parameter tells the Claude Messages API to reuse an existing container across messages. It takes the container ID from an earlier response and sits beside the `skills` list that names the Agent Skills. The code execution tool is included again. In this Anthropic Python SDK example, `response1` is the first response and `messages` holds the conversation so far:

```python
response2 = client.messages.create(
    model="claude-opus-5-6",
    max_tokens=4096,
    container={
        "id": response1.container.id,
        "skills": [{"type": "anthropic", "skill_id": "xlsx", "version": "latest"}],
    },
    messages=messages,
    tools=[{"type": "code_execution_20250825", "name": "code_execution"}],
)
```